An engineer planning a warehouse assistant wants Claude to check stock in the company's inventory system and also to look up supplier news online. Before estimating the work, she needs to know which pieces her own backend has to execute.

On Claude Platform, the main thing separating one tool from another is where its code runs. Client tools execute inside the developer's application: Claude responds with `stop_reason: "tool_use"` and one or more `tool_use` blocks, the application performs the operation, and it sends back a `tool_result`. Server tools execute on Anthropic's infrastructure.

Her stock check is a function she defines, so it is a client tool and her backend must run it. The supplier news lookup can use `web_search`, a server tool, so Anthropic carries out the search and she writes no search code.